A seed-managed marketplace in Claude Code is read-only. The term covers any plugin marketplace (a catalog that Claude Code installs plugins from) that an operator pre-populated through `CLAUDE_CODE_PLUGIN_SEED_DIR`. Because of the read-only treatment, this command refuses to update such a marketplace:

```shell
claude plugin marketplace update <name>
```

It fails with `Marketplace '<name>' is seed-managed (<dir>)` and a hint to ask your admin.